The **Breakdown** tab (beta) on the **Analytics** page of the Claude government organization admin portal counts days in UTC. This sets it apart from the **Overview** tab, where times are shown in your browser's time zone. When you pick **First day** and **Last day** on **Breakdown**, read those dates as UTC days, not as local ones.